Tomás committed a folder-setup automation to his repository's `.claude/settings.json`. He opened a Claude Desktop SSH remote session on his Linux server with **Worktree** turned on, and the automation never ran.

That result is expected. Claude Desktop 18.57950.1 or later runs a Linux host's `WorktreeCreate` hook by default, which creates the folder that the session works in, but it skips the hook in cases such as these:

* The hook comes from the project's `.claude/settings.json`.
* The device gets its configuration from the Enterprise Admin Console.
* The inference provider is the Claude API.
* Code sessions get `code` settings from a Claude apps gateway.

Tomás has hit the first case. The other three depend on how Claude Desktop is deployed, so he should check those with his administrator too. The list gives examples, and other cases can exist.